A finance analyst notices that AI tools have spread across her company, and the board now asks what the spending has actually produced. Canva, the design and collaboration platform, reached a similar point. Anthropic's customer story about Canva reported that the company was shifting from "AI everywhere" to "AI impact." The purpose of that shift was to better quantify the productivity gains and business benefits of Canva's AI investments. Canva had first focused on spreading AI use, with tools such as Claude for Work, and on encouraging employees to test, learn and experiment. At the time of the story, the move toward quantifying results was described as what Canva was looking ahead to.